A product analyst connects Claude Code to her company's internal tools through MCP servers. Two things bother her: she can't tell at the start of a session that a server is waiting for sign-in, and tool calls sometimes come back rejected partway through the work.

Claude Code 2.1.193 changed both situations. At startup, a notice now appears when MCP servers need authentication, and it points at `/mcp`, the interactive MCP menu.

For servers that use `headersHelper` auth, the helper now re-runs and reconnects automatically when a tool call returns 401 or 403. Those two HTTP status codes are the triggers for the automatic re-run. On 2.1.193 or later, she follows the startup notice to `/mcp` for servers that need sign-in, and `headersHelper` servers reconnect on a 401 or 403 without her stepping in.